A compile error stops a developer at a survey-research firm. She submitted thousands of free-text answers to Claude as one bulk job, and when fetching the output in Go she wrote `results, err :=` out of habit. The compiler reports an assignment mismatch.

The job is a message batch, and the Anthropic Go SDK (anthropic-sdk-go) reads its results with `client.Messages.Batches.ResultsStreaming`. Unlike `Batches.New` or `Batches.Get`, this method returns a single value instead of a result-and-error pair: `*jsonl.Stream[anthropic.MessageBatchIndividualResponse]`, a stream whose element type is the individual response. It takes a `context.Context`, the batch ID string and an `anthropic.MessageBatchResultsParams` value, and sends GET /v1/messages/batches/{message_batch_id}/results. Assigning to one variable fixes the build.

```go
stream := client.Messages.Batches.ResultsStreaming(
	ctx,
	messageBatchID,
	anthropic.MessageBatchResultsParams{},
)
// stream is *jsonl.Stream[anthropic.MessageBatchIndividualResponse]
```